`github_repository` and the GitHub MCP server do different jobs in Claude Managed Agents (beta). The first is a session resource that clones a repo into the container and gives the agent filesystem and git access, nothing more. The second is a server that supplies GitHub tools to the agent, among them `create_pull_request`. A session set up with only the resource can edit files and run `git`, but it cannot generate a pull request. Pull requests need both pieces.